After an MCP (Model Context Protocol) server successfully handles a client's `tools/list` request for its tools, it wraps the answer in a JSON-RPC envelope. Under the 2026-07-28 schema, that envelope contains the version string `"2.0"` in `jsonrpc`, a `RequestId` in `id`, and the tool listing itself, a `ListToolsResult`, in `result`:

```typescript
interface ListToolsResultResponse {
  jsonrpc: "2.0";
  id: RequestId;
  result: ListToolsResult;
}
```

The outer message is therefore the `ListToolsResultResponse`, while `ListToolsResult` names only the payload inside it.